Perfume names come out of a fragrance startup's tool in two moods: "safe" sends `temperature` 0.5 and "daring" sends 1.3. The founder runs both against Claude models with the OpenAI SDK, and "safe" fails on `claude-opus-4-8`.

In Anthropic's OpenAI SDK compatibility layer, `temperature` ranges from 0 to 1 inclusive. A larger value is capped, so the daring 1.3 is treated as 1. The failure comes from a model rule: Claude 4.7 and later models and Claude Mythos Preview return a 400 error for any value below 1. For those models, the fix is to omit `temperature` from the request altogether. On an earlier model such as `claude-sonnet-4-6`, 0.5 falls within the accepted range, provided the request doesn't also set `top_p`, because that pairing returns a 400 error.